A crossword-construction helper stores every response from Claude Mythos 5.2, and its author is sketching which parts of a request must stay fixed so that stored reasoning remains usable in later turns.

The answer lies in the `signature` carried by each `thinking` block. On models with preserved thinking, including Claude Mythos 5.2, that `signature` records two things: the model that produced the block, and the conversation that produced it. The conversation has three parts:

- the top-level `system` prompt,
- the set of `tools`,
- every message before the block.

For the crossword helper, this covers its grid-building instructions, its word-lookup tool definitions and all earlier exchanges about clues. Those are the parts the Claude API compares when the transcript comes back, so the author resends them unchanged and puts anything new at the end.